Comparing two models of one complex calls for a measure of how well their poses agree. Under the CAPRI classes, a score of at least 0.23 counts as acceptable, at least 0.49 as medium and at least 0.80 as high, so a value of 0.55 falls in the medium class. The binder-gauntlet skill's thresholds reference lists these cut-offs for DockQ, citing Basu & Wallner in PLoS One (2016) along with DockQ v2.